# Decision guide: will a new session send events to my Cowork collector?

Cowork monitoring on Team and Enterprise plans exports OpenTelemetry events to a collector configured in **Organization settings > Data and privacy**. Work through these questions for a session that is about to start.

**Is it a Code tab session?** Then the Cowork collector settings don't cover it.

**Is it a Cowork session on a user's computer in Claude Desktop?** The collector settings cover every such session. Monitoring of local sessions needs Claude desktop app version 1.1.4173 or later.

**Is it a Cowork session in the cloud, or a chat in the unified Claude experience?** It can send events if the collector meets the requirements for cloud sessions. Among them, the collector must be reachable from the public internet, and its URL must start with `https://` and use a hostname rather than an IP address. Some compliance configurations, the HIPAA configuration being one, stop both cloud sessions and these chats from sending events.

**Did someone click Clear under Monitoring?** That button removes the collector settings, plus the **Content capture** selection where those checkboxes show. New chats and new cloud sessions then send nothing. A new local session goes quiet only after Claude Desktop has loaded the change, and before that it can still reach the removed collector.

**If events flow, what content do they hold?** The **Content capture** checkboxes, which not every organization has yet, choose content beyond metadata. A new Cowork session uses the selection saved at its start, and a new chat can do the same. A local session that can't read the selection at startup carries no content.